**Questions and answers on pull request review with Qodo Merge**

*What is Qodo Merge?*
It is the pull request review product from Qodo, an Anthropic customer, and it is powered by Claude. A pull request (PR) is a proposed code change submitted for review before it is merged. Qodo Merge provides instant reviews at that point.

*How much does it review?*
Anthropic's customer story on Qodo reported approximately 1 million pull requests per quarter across enterprise customers.

*Why does review matter so much for AI-generated code?*
The customer story argues that such code, if not properly reviewed, can bring quality risks that cost enterprises millions. It singles out high-risk environments like payment systems and large-scale customer platforms, where one unreviewed bug could cascade into massive financial losses or security breaches.

*What changes for a team that uses Qodo?*
According to the story, review cycles get shorter because Qodo's recommendations are actionable and can be applied directly, which prevents stale and abandoned pull requests. Qodo also writes clear PR descriptions that help developers understand AI-generated code, and it checks code for compliance with ticket requirements.

*Which model did Qodo credit, and for what?*
Avishay Bikowsky, Product Manager at Qodo, named Claude Sonnet 4. He said it "enables Qodo to deliver exceptional results by identifying high-impact code suggestions aligned with company engineering policies and accurately describing code changes in ways that accelerate reviewer comprehension."